# Prompt Collaboration Before and After Shareable Prompts in the Anthropic Console

When Anthropic redesigned the Anthropic Console, it presented the product as one place to build, test, and iterate on AI deployments with Claude and with teammates. Shareable prompts were one of three additions in that upgrade, alongside support for Claude 3.7 Sonnet and the ability to control the extended thinking budget. All users were given access to the upgraded Console.

Anthropic's reason for adding sharing was that prompts are often a group effort. Developers, domain experts, product managers, and QA specialists frequently need to collaborate on them to reach optimal results. The table contrasts the earlier practice with the new feature, as Anthropic described them.

| | Before shareable prompts | With shareable prompts |
|---|---|---|
| Where prompts were handled | Documents or chat applications | Directly in the Anthropic Console |
| How teammates got a prompt | Copying and pasting | Access to a shared library of prompts |
| Effect Anthropic described | Version control issues and knowledge silos | Easier to establish best practices and ensure consistent quality |

Shareable prompts give an organization a centralized way to develop, refine, and standardize its prompts. Team members can both access the shared library and collaborate on what it contains. Anthropic says the gain in consistency extends across all of an organization's Claude-powered applications.